**I assumed the "measured" tag was only for diffs we're keeping. What do dropped changes and untested ideas get?**

"Measured" isn't reserved for winners. In a measured latency search on a Claude API workload (many changes weighed on an eval), the tag on a diff follows from its status in the options table and from whether it has met the eval:

- A change with status kept, dropped or can't tell is tagged *measured* once it has met the eval.
- The same change is tagged *quality not checked* until then.
- A change with status not tried is tagged *proposed*.

A dropped change that ran on the eval is therefore *measured*, a kept change that hasn't met the eval yet is *quality not checked*, and your untested ideas are *proposed*.